`APIConnectionError` in the Claude Python SDK covers every connection failure that happens before a response arrives, client timeouts included. `APITimeoutError` is narrower and catches only a client timeout, where the SDK stopped waiting. Error responses and error events in a stream go to `APIStatusError`, whose `status_code` identifies statuses that lack a class, such as 402. All three are in the `anthropic` package. Here `send_request()` stands for the application's API call:

```python
try:
    send_request()
except anthropic.APITimeoutError:
    ...
except anthropic.APIConnectionError:
    ...
except anthropic.APIStatusError as e:
    if e.status_code == 402:
        ...
```